Which version should a new Google Kubernetes Engine (GKE) cluster be pinned to? A developer of a localization-testing service is filling in the cluster form and intends to host Claude Managed Agents (beta) sandboxes with Anthropic's `cma-sandboxes` Helm chart.

The chart accepts GKE 1.35, or 1.36.3-gke.1767000 or a later 1.36 version. An earlier 1.36 build falls outside that range.

The version also has to stay put. Sandboxes can fail after an automatic upgrade to the next minor version, so the cluster needs a maintenance exclusion that blocks minor version upgrades before the chart is installed.

That exclusion expires. It lasts at most until support ends for the cluster's minor version. The developer should note that date and upgrade the cluster by hand beforehand, following "Upgrading a GKE cluster" in the chart's install guide in the `anthropics/anthropic-cli` GitHub repository.